**Splitting the reading without splitting the answer**

A Q&A agent on Claude Managed Agents (beta) is asked how a setting changed across twenty changelog files. Extra solvers or graders would be the wrong addition, but handing the files to copies of the agent for reading is fine. At this scale dynamic workflows stay off through `workflows: {"type": "disabled"}`, and any workflow-run line is left out of the `system` prompt; they remain on only if the question covers hundreds of documents. The copies come from a roster containing just `{"type": "self"}`.